Multi-step work can be handled with help from prebuilt agents that send any decision needing judgment to its owner. In one Claude Marketplace listing announced on November 4, 2026, every such agent carries a separate identity, permissions with a defined scope and an audit trail, and draws its context from the Asana Work Graph. Anthropic lists these agents as Asana AI Teammates.